`getCallElement(accessToken, callElementId)` is the second JavaScript function in the Zoom plugin's Phone API Service Pattern example, part of Anthropic's knowledge-work-plugins repository. It places the call element ID at the end of the Zoom Phone call element URL, fetches that address, and hands back the parsed JSON response without reshaping it.

```javascript
export async function getCallElement(accessToken, callElementId) {
  const res = await fetch(`https://api.zoom.us/v2/phone/call_element/${callElementId}`, {
    headers: { Authorization: `Bearer ${accessToken}` },
  });
  if (!res.ok) throw new Error(`call_element failed: ${res.status}`);
  return res.json();
}
```